**Q: Zoom Room controller apps: which endpoint configures them?**

Use this call, shown with the Zoom API base URL:

```
POST https://api.zoom.us/v2/rooms/controller/apps/config
```

Its operation ID is `ConfigZoomRoomControllerApps`, and its summary reads "Config Zoom Room Controller Apps". In the Zoom Rooms API inventory kept in the partner-built Zoom plugin for Claude (`rooms.md` in the `rest-api` skill, repository anthropics/knowledge-work-plugins), this is the only operation under the Room Apps tag, which makes Room Apps the smallest of the API's 10 tags. The inventory advises checking the Zoom API Hub operation page for the exact scopes before implementation.